**None of our prompts mention workflows, so our agents on self-hosted Claude Managed Agents won't use them. Right?**

That isn't a safe assumption. Dynamic workflows (beta), in which an agent writes a script that starts many agents and the server runs it in the background, are on by default on a self-hosted Claude Managed Agents server. What decides whether an agent has them is its definition: an agent whose multiagent type is `multiagent_20261001` has workflows unless the definition turns them off. An agent that has workflows can start a run without being asked, so leaving the subject out of your prompts doesn't prevent one. To rule runs out, disable workflows in the agent's workflow settings or turn the feature off for the server.